**Worked example: cleaning a shell before switching `ant` to Google Cloud**

A developer has used the `ant` CLI with the Claude API and now needs Claude Models on Google Cloud (Anthropic managed), which Anthropic operates and which authenticates with Google credentials. Her `ant` is already the latest release, 1.43.0 or later. Her shell and scripts hold these leftovers:

| Leftover | Effect on this platform | Action |
|---|---|---|
| `ANTHROPIC_API_KEY`, `ANTHROPIC_PROFILE` | Outrank the Google Cloud settings | Unset |
| `--profile` in a script | Outranks them as well | Remove |
| `ANTHROPIC_BASE_URL` | Not used, and neither is `--base-url` | No effect |
| `ANTHROPIC_GOOGLE_CLOUD_BASE_URL` | Overrides the URL and receives the Google token, as `--google-cloud-base-url` does | Unset |
| An `ant beta:worker` call | Not supported | Remove |

She then checks for the other settings that take precedence: `ANTHROPIC_AUTH_TOKEN`, the flags `--api-key-stdin` and `--auth-token-stdin`, and Anthropic's Workload Identity Federation variables, which are `ANTHROPIC_FEDERATION_RULE_ID`, `ANTHROPIC_ORGANIZATION_ID`, `ANTHROPIC_SERVICE_ACCOUNT_ID`, `ANTHROPIC_IDENTITY_TOKEN` and `ANTHROPIC_IDENTITY_TOKEN_FILE`. None is present.

Her habit is to run `ant auth login`, but it doesn't apply here, so she signs in through `gcloud`. She could pass `--google-cloud-project` and `--google-cloud-workspace-id` on commands, and chooses variables instead (placeholder values shown):

```bash
unset ANTHROPIC_API_KEY ANTHROPIC_PROFILE ANTHROPIC_GOOGLE_CLOUD_BASE_URL
gcloud auth application-default login
export ANTHROPIC_GOOGLE_CLOUD_PROJECT=my-project
export ANTHROPIC_GOOGLE_CLOUD_WORKSPACE_ID=wrkspc_...
```